**Code review: a preflight check on Claude Files API IDs**

*Change under review:* before a nightly job sends 60 stored contracts to Claude, a Python function confirms that every saved file ID still exists.

**Comment 1: the first draft sees only one page.** It calls `client.files.list()` once and searches the result. The list endpoint is paginated, and the SDK call hands back the first page: 20 files by default, newest first. Older contracts would look missing. A full walk needs the `next_page` cursor passed back as `page`, or the SDK's auto-pagination helpers. Raising `limit` helps only up to its ceiling of 1,000.

**Comment 2: paging isn't needed here.** The job knows which files it wants. The list request accepts up to 100 file IDs as `ids[]` query parameters, so 60 fit in one request. That response is always a single page whose `next_page` is `null`, so no loop is required.

**Comment 3: remove `limit` from the revision.** The second draft sends `ids[]` together with `limit`. Neither `limit` nor `page` can accompany `ids[]`.

**Comment 4: no error will reveal a missing file.** The revision relies on an exception handler. When an ID doesn't resolve to a file in the workspace, the API simply omits it from `data` and reports no error. Detect the gaps by comparing what was requested with what came back:

```python
def missing_ids(requested_ids, returned_ids):
    return set(requested_ids) - set(returned_ids)
```

Here `returned_ids` holds the `id` of each entry in `data`. If the contract count grows past 100, split the IDs across several requests.